**The Jira-style MCP server I want Claude to use rejects anonymous calls. Do I add a custom HTTP header to my Messages API request?**

Credentials belong in the request body. With the MCP connector, the beta Messages API feature that connects Claude to remote Model Context Protocol (MCP) servers, each server has an entry in `mcp_servers`. For a server that requires OAuth, put the access token in that entry's `authorization_token` field:

```json
{
  "mcp_servers": [
    {
      "type": "url",
      "url": "https://example-server.modelcontextprotocol.io/sse",
      "name": "issue-tracker",
      "authorization_token": "YOUR_ACCESS_TOKEN_HERE"
    }
  ]
}
```

The value is an access token that you obtained before the call. The request still needs a matching `mcp_toolset` entry in `tools` and one `mcp-client` beta header that your platform accepts, such as `mcp-client-2026-11-21`.